**Q: Two idle events in a row, both marked as refusals. Two separate refusals? (Claude Managed Agents, async tools enabled.)**

Not necessarily. When a Claude Managed Agents session uses async tools, a later idle event can repeat a refusal that an earlier one already reported. The second `session.status_idle` event may therefore describe the same refused turn as the first. Write your handler so that it doesn't treat every idle event carrying a refusal as a fresh one; otherwise an alert or a retry could fire twice for one refusal. The test on each event stays the same: `stop_reason.type` or `stop_details.type` is `refusal`, and either can be the only sign. The rules for these repeats are on the page "Script and thread rules for async tools" in the Claude Platform docs.